**Q: I installed Anthropic's small-business plugin. How do I get it to tidy up one of my deals in the CRM?**

Say "clean up HubSpot," "clean up Salesforce," or "is this deal up to date," and point the request at a particular deal. Those phrases start the deal cleanup checklist of `crm-autopilot`, one of the skills in the small-business plugin that Anthropic keeps in the anthropics/knowledge-work-plugins GitHub repository. The checklist lists the deal fields to check and the evidence needed to flag each one. It is scoped to a specific deal, so name the deal you mean when you ask.